Security posture activities in the Activity Feed of Anthropic's Compliance API come with three handling rules for the code that reads them. First, a value of `control`, `action`, or any other field that is not among the documented values should be passed through as received. Second, a field that the code does not expect should be ignored. Third, a key that is missing and a key whose value is `null` should be handled the same way.